**`EffortCapability` (Claude Models API)**

`EffortCapability` is the object in the Claude Models API that gives effort (reasoning_effort) capability details. Besides a `supported` boolean, it has one field per effort level: `low`, `medium`, `high`, `xhigh` and `max`. Each level is a `CapabilitySupport` object, meaning an object whose `supported` boolean says whether the model supports that level. Only `xhigh` can also be null.

```
EffortCapability object
  high: CapabilitySupport
  low: CapabilitySupport
  max: CapabilitySupport
  medium: CapabilitySupport
  supported: boolean
  xhigh: CapabilitySupport or null
```